A result typed as `unknown` is expected when a Claude TypeScript SDK request passes an imported or generated JSON schema to `jsonSchemaOutputFormat()`, the helper that hands a plain schema to `client.messages.parse()` for structured outputs. In that case `parsed_output` carries no inferred shape. To have TypeScript infer the type automatically, write the schema in code and mark it with `as const`.

```typescript
const schema = {
  type: "object",
  properties: { email: { type: "string" } },
  required: ["email"],
  additionalProperties: false
} as const;

const format = jsonSchemaOutputFormat(schema);
// parsed_output is then typed as { email: string } | null
```